An infrastructure engineer plans to serve Claude's settings from one virtual machine in the company's main region. A colleague proposes a script that writes the settings onto each laptop instead.

The first idea is a bootstrap server, one way to deliver configuration to Claude Desktop on 3P, the desktop app that routes inference through a third-party provider. The organization hosts and runs it. If it's unreachable when the app launches, the app has no inference provider until the server recovers, so she should run it across multiple replicas or regions.

The script counts as the company's own delivery tool, which the company must then maintain and version. If the tool writes to the local configuration file, users can edit those settings.